**Q: Isn't `enumNames` the proper way to label options in an MCP elicitation where the user picks one?**

It is the legacy, non-standard way. SEP-1330, the Final MCP proposal created 2025-08-11, defines a standards-compliant replacement called `TitledSingleSelectEnumSchema`. It swaps the `enum` array for `oneOf`, an array of objects in which `const` is the value and `title` is the display name:

```json
{
  "type": "string",
  "oneOf": [
    { "const": "#FF0000", "title": "Red" },
    { "const": "#00FF00", "title": "Green" },
    { "const": "#0000FF", "title": "Blue" }
  ],
  "default": "#00FF00"
}
```

The `default` here is the `const` value `"#00FF00"`, not the title `"Green"`. SEP-1330 preserves the design as accepted, and authoritative requirements are in the current MCP specification.